# `/merger-model` Compared with the Other Investment Banking Plugin Commands

The Investment Banking plugin in Anthropic's anthropics/financial-services GitHub repository offers seven commands, and its README describes what each one produces.

| Command | README description |
|---|---|
| `/one-pager [company]` | One-page strip profile for pitch books |
| `/cim [company]` | Draft Confidential Information Memorandum |
| `/teaser [company]` | Anonymous one-page company teaser |
| `/buyer-list [company]` | Strategic and financial buyer universe |
| `/merger-model [deal]` | Accretion/dilution M&A analysis |
| `/process-letter [deal]` | Bid instructions and process correspondence |
| `/deal-tracker` | Track live deals, milestones, and action items |

Four commands are listed with a single company, two with a deal, and `/deal-tracker` with no argument. Of the two deal commands, `/process-letter` covers bid instructions and correspondence, while `/merger-model` is the one that builds an accretion/dilution merger model. Accretion and dilution are the finance terms for an acquisition raising or lowering the buyer's earnings per share. The README counts merger models under its Transaction Support feature, next to deal tracking and data packs.

The definition of `/merger-model` lives in `plugins/vertical-plugins/investment-banking/commands/merger-model.md`. That file treats the deal as a pair of companies, the acquirer (the buyer) and the target (the company bought), and it covers two situations:

- **Both companies are provided.** Claude is told to use the acquirer and target that were given.
- **They are not provided.** Claude is told to ask the user for deal details.

The work itself is handed to a skill: the file directs Claude to load the `merger-model` skill and to build what it calls a merger consequences analysis.